**`anthropic::transport::mock` doesn't resolve in my tests. Is that module real, and how is it used?**

It's real, and it is installed through a feature of the Anthropic Rust SDK (beta). Add the crate as a dev dependency with `test-util`:

```bash
cargo add --dev anthropic --features test-util
```

Using the mock takes three steps: create it, queue the reply that should stand in for Claude's, and get a client from it.

```rust
let api = anthropic::transport::mock::MockHttpClient::new();
api.push_message(Message::mock("Hi"));
let client = api.client();
```

Pass `client` to the code under test in place of the one that you would normally create with `Client::from_env()`. This is easiest when your functions accept a client as a parameter.